A retail-forecasting vendor adds a Microsoft Foundry deployment hosted on Anthropic to serve some of its customers. Requests labeled with a customer's ID are rejected there, though the ID was copied correctly. The engineer rechecks the string several times and finds no typo.

The ID is a user profile ID, the `uprof_` value that tells Anthropic which end customer a request is for. Foundry deployments hosted on Anthropic verify it on every request. Besides the ID's format, the check depends on a link between two organizations: the one that holds the Foundry resource and the one that created the user profile. Without that link, the request fails with a `400` error of type `invalid_request_error`. The engineer should identify both organizations and confirm that they're linked, because editing the request won't correct a missing link.